**Medical necessity summaries and documentation completeness**

Two questions about a prior authorization request are what the argument for medical necessity is and whether every required document has been included. Claude addresses both through the Prior Auth Review sample skill. Following its initial checks, which a human reviewer verifies, the skill pulls out clinical data to build a summary of the medical necessity argument and confirms that the required documentation is all there.